# Memo: Two Failing Evals on the Claude Product-Description Writer

**To:** Engineering manager
**Re:** Request for a full prompt rewrite

Our eval suite, the automated tests that score Claude's output against our success criteria, shows two failures on the product-description writer. One test checks that descriptions follow our house structure. The other checks response latency. You asked for a single prompt rewrite to fix both, and I recommend treating them separately.

Anthropic scopes its prompt engineering guidance to success criteria that a prompt can control, and it cautions that not every failing eval is best solved by prompt engineering. Each failure therefore needs its own diagnosis before anyone edits text.

**The structure failure.** I consider this a prompting problem. Anthropic documents a range of techniques for Claude, among them clarity, examples, XML structuring, role prompting, thinking, and prompt chaining. Every one of them is covered in "Prompting best practices" (platform.claude.com/docs/en/build-with-claude/prompt-engineering/claude-prompting-best-practices). That page is the living reference and the recommended starting point, and it also carries model-specific tuning guidance for Claude's latest models. I plan to try examples and XML structuring first and rerun the eval after each change.

**The latency failure.** A prompt edit may be the harder route here. On Claude Platform, latency and cost can sometimes be improved more easily by selecting a different model. The word "sometimes" matters: a switch is not guaranteed to help, so I want to run the unchanged prompt on another Claude model and measure the outcome.

**Proposed sequence.** We run the model comparison first. We then tune the prompt for structure on whichever model we keep, using the model-specific guidance in "Prompting best practices".